**Watching Claude change an open page, row, or file**

A user who has a file, a row, or a page open and wants it changed can ask Claude to do it and see the edit show up in the tool while Claude works. No new approval method is involved: the user approves the action just as they would approve an action from a connector. Anthropic describes this behavior as part of interactive connectors, which can open a connected tool inside Claude where the connector supports it.